Two reviewers in a Claude Enterprise organization can reach opposite decisions about one member's request for a higher spend limit. If one of them approves it and an automated policy later tries to decline it, the Spend Limits API rejects the denial, and that rejection signals a real conflict. A repeated denial behaves differently: when the request was denied earlier, the API answers 200 with the existing resource. Both behaviors belong to `POST /v1/organizations/spend_limit_increase_requests/{id}/deny`, which is called with an Enterprise Admin API key that holds the `write:spend_limits` scope.